Hannah, the operations lead at a travel-booking agency, has opened the Data retention page of Claude Console because a colleague told her the control for thumbs up and thumbs down ratings lives there. The page's name says nothing about ratings, and she suspects she has been sent to the wrong place.

She is on the right page. The feedback switch for a Claude Console organization is found under "Usage data and feedback" on the Data retention page, whose address is platform.claude.com/settings/privacy. That label is what she should look for.

As an Admin of the Console account, Hannah can toggle the switch on or off once she finds it. Its position determines whether members of her organization are able to submit thumbs up / thumbs down feedback to Anthropic.